Step one of the Zoom plugin's REST API runbook, part of Anthropic's knowledge-work-plugins repository, is to confirm the auth flow and endpoint. The runbook says a Zoom integration should choose the OAuth flow that matches its use case, naming four options: S2S, User, PKCE and Device. Tokens should be requested from the URL `https://zoom.us/oauth/token`. According to the runbook, using the wrong flow or the wrong token endpoint causes immediate auth failures.